**I run IT for an organization on Claude's Enterprise plan. My understanding is that Claude Cowork comes with it and that we get ways to monitor it. Have I got that right?**

Yes on both counts. Anthropic includes Claude Cowork in the Enterprise plan. Cowork is the capability through which Claude completes multi-step tasks in the files and tools a user chooses. Four things are available on Enterprise for managing and watching it: admin controls, usage analytics, the Analytics API and OpenTelemetry observability. Anthropic says that Cowork activity streams to your SIEM through OpenTelemetry. Usage limits apply, and plans are subject to change at Anthropic's discretion.